For a Claude Code plugin's agents to be found automatically, their files go in one particular folder inside the plugin. Every `.md` file placed there, for example `analyzer.md`, `reviewer.md` or `generator.md`, is auto-discovered. That folder is `agents/`, located under the plugin's own directory, as documented by the agent-development skill of the plugin-dev toolkit in anthropics/claude-plugins-official.